**Q: I've been summing `totalTokens` from my PostToolUse hook on Claude Code's `Agent` tool to track subagent spend. The numbers seem low. Isn't that the total for the run?**

Despite the name, it isn't. In the `Agent` tool's `tool_response`, `totalTokens` is the combined input, output, and cache token count from the subagent's final API request only. The `usage` object has the same scope and breaks that last request down into `input_tokens`, `output_tokens`, `cache_creation_input_tokens`, and `cache_read_input_tokens`. Earlier requests in the run aren't counted in either field.

For token and cost rollups across subagents, use Claude Code's token and cost counters, filtered to `query_source` `"subagent"`.